**"What did the player actually type?"**

A community manager for a text-adventure game opens a safety record, sees a policy category and a timestamp, and messages the developer asking for the player's words.

The record is a Safety Case from Enterprise Frontier Safeguards (EFS, in beta). It carries identifiers and details such as status, timestamps, policy categories, and any enforcement action taken. It also carries references to the related Transcripts. It never contains the prompt or the response. The readable copy lives in the Transcript, so the developer follows the reference from the Safety Case to the Transcript. When a bucket is selected under the workspace's **Safety Case and Transcript storage** setting, Transcripts and Safety Cases are delivered to that same bucket, so both halves of the answer are in one place.